To measure how well an agent explains why an incident happened, one Anthropic customer runs evals built on real production incidents and scores the agent's root cause analysis against the causes its own engineers found. On these tests, the customer reported, one model reasoned more strongly than Opus 5 and diagnosed the hardest incidents in the set. The agent is Bits Investigation, and the model the customer described as leading is Claude Fable 5.1.